`GET /v1/sessions/{sid}/threads` lists the threads of a Claude Managed Agents (beta) session, and it helps diagnose missing live previews. When a stream carries buffered events without any `event_start` or `event_delta`, one explanation is that the turn ran on a different thread, and this list shows which thread ran. The other explanation is that the connection never opted in. The `event_deltas[]` query parameter applies per connection and not per session, so an opt-in on one stream does nothing for another.